**Q: I've heard that Anthropic's counsel changed how Claude Tag reviews things just by messaging it in Slack. True?**

That is true. Anthropic's August 28, 2026 post recounts that after Claude Tag, which brings Claude into chat tools, resolved a flagged newsletter item on its own, product counsel Molly Villagra tagged @Claude in the marketing legal review channel and wrote: "Your three bullets are good callouts, but they can all be verified by you. Will you try to verify these things in real time when you flag them in the future?" At her request, Claude Tag added this instruction to the set it follows in all future reviews. Anthropic said this allows it to improve with channel feedback in real time.